`BetaManagedAgentsSessionStatusIdleEvent` and `BetaManagedAgentsSessionStatusTerminatedEvent` are the two events that can end a C# stream loop for Claude Managed Agents (beta). Terminated always ends it. Idle ends it unless the stop reason is `BetaManagedAgentsSessionRequiresAction`, in which case reading continues. The idle event also has `StopDetails`, which can show a refusal.

```csharp
// inside switch (e.Value)
case BetaManagedAgentsSessionStatusIdleEvent idle:
    Console.WriteLine($"Idle: {idle.StopReason.Type.Raw()} {idle.StopDetails}");
    done = idle.StopReason.Value is not BetaManagedAgentsSessionRequiresAction;
    break;
case BetaManagedAgentsSessionStatusTerminatedEvent:
    done = true;
    break;
```